**Q: Pasted `/plugin install ...` from a README into my terminal and got `zsh: no such file or directory: /plugin`. My coworker on Bash sees `bash: /plugin: No such file or directory`. What are we missing?**

You both typed a Claude Code command at a shell prompt, so the shell went looking for a file named `/plugin` and found none. The two messages are the Zsh and Bash wordings of one mistake.

Start a Claude Code session:

```shell
claude
```

Then enter the same command at the Claude Code prompt:

```text
/plugin install <plugin>@<marketplace>
```

If you'd rather stay in the shell, run `claude plugin install <plugin>@<marketplace>`, which installs without starting a session.